**I built on the "Build an async tool loop" tutorial and plugged in my own tools. One threw an exception and the whole loop exited. Shouldn't the sample handle that?**

For your own tools, the tutorial's programs leave that step to you, in every language. Catch the error in your tool-handling code and answer the call with a `failed` result, a `tool_result` that tells Claude the call has ended.

This applies in two situations with async tools on the Claude Messages API. A quick tool, one that you answer right away with a final result, can fail. A slow tool, one that you'd normally answer with `status: "running"`, can be unable to start. In both, send the `failed` result and carry on, without letting the error end the loop.